# How to clear out orphaned plugin dependencies in Claude Code

Claude Code can install a plugin automatically because another plugin depends on it. Once no installed plugin needs that dependency, it is an orphan, and the shell command `claude plugin prune` removes it. The alias `claude plugin autoremove` does the same job. Plugins that you installed yourself are never removed by this command.

**Step 1: choose the scope.** The flag `-s, --scope <scope>` accepts `user`, `project`, or `local`. If you omit it, the command prunes at `user` scope.

**Step 2: preview.** Add `--dry-run` to see the candidates without changing anything:

```bash
claude plugin prune --scope project --dry-run
```

The output lists the orphaned dependencies and closes with `(dry run — nothing removed)`. If there are no orphans, you get a line beginning `Nothing to prune` and can stop here.

**Step 3: remove.** Run the same command without `--dry-run`:

```bash
claude plugin prune --scope project
```

In an interactive terminal, Claude Code shows the list again and asks `Remove? [y/N]`. Nothing is deleted until you confirm. To skip the question, pass `-y` or `--yes`; the command then removes the orphans and prints `Removed N auto-installed plugins: <names>`.

**Step 4: check the result by reading the output.** The command exits `0` whether you accept or decline at the prompt, so the exit status alone does not tell you that anything was removed.